# Reference: Claude Desktop version thresholds in Claude for Government

Several Claude for Government changes from November 2026 take effect only from a given Claude Desktop version. Knowing a member's version tells an administrator which behavior to expect.

| Claude Desktop version | Release | What changed |
|---|---|---|
| 1.46388.1 or later | 2026.11.10.1 (breaking) | **Bypass-permissions mode** began to apply in every organization. |
| 2.2553.0 or later | 2026.11.10.1 | The connection's displayed name changed from "Gateway" to "Claude for Government". |
| 4.29.0 or later | 2026.11.10.1 | Imports began to leave out oversized chats and projects. |
| 4.29.0 or later | 2026.11.05.1 | A notice announced that two Chat switches stop affecting members with Cowork. |

**Bypass-permissions mode.** The setting is under Config > Integrations and used to cover only organizations whose Config page has a **Claude Code** section. Because it is **Blocked** by default, newly covered members were asked to restart and can't use the mode until an admin chooses **Allowed**.

**Imports.** When a member imports from Claude for Government Web, a chat or project that is too large is skipped instead of failing the whole import. A "Not imported:" chat tells the member to contact their administrator, and the Compliance API's `user.web_data_export_completed` activity counts the skipped items in `left_out_conversations_and_projects_too_large`.

**Chat switches.** The notice appeared on **Claude Desktop home** in the Admin Console. It said that from November 10, 2026, turning off **Chat in Claude Desktop** or **Advanced file analysis in Chat** has no effect for members who have Cowork.

A member on a version between 2.2553.0 and 4.29.0, for example, meets the first two thresholds but neither of the last two.